**Is there a way to put a new plugin at the top of a Claude Tag Bundle's list with one update?**

Not while you keep any existing plugins. Update Bundle Plugins in the Claude Tag API (beta, Claude Enterprise organizations only) can't reorder. Plugins you keep stay in the order they already had, and plugins you add go after them in the order you sent.

Suppose a Bundle holds plugins A, B and C, and your `plugin_ids` value lists E, C, D, A. The result is A, C, E, D: B is removed because you left it out, A and C keep their relative order, and the newcomers E and D follow as sent.

Removing plugins and adding them again to rearrange them is risky, since removed plugins can't always be added back.